Sixty-four subagents can run at once in a Claude Code session on a machine with over 4 GB of memory, while a machine with 4 GB or less gets a cap of 32. These memory-based defaults apply from v2.1.349. A subagent is an assistant that works on a delegated task in its own context window. For a different cap on simultaneous subagents, assign a positive whole number to `CLAUDE_CODE_MAX_CONCURRENT_SUBAGENTS`.